A day of waiting with no change in status points you back to your own upload. Anthropic sends no error for an invalid response file in Enterprise Frontier Safeguards (beta), so the Safety Case, its request that you investigate a set of messages, keeps `status.type` at `open`. Look for problems such as a repeated `item_id` in `verdicts`, categories sent with `no_violation`, a duplicate key, or a byte order mark. Then write a corrected file in its place. These checks come from the rules for a valid response file.